Plugins are a way to extend Claude Code. A plugin can add three kinds of things: skills, hooks, and MCP servers, where MCP stands for Model Context Protocol and an MCP server gives Claude access to external tools, databases, and APIs. In the Claude Code VS Code extension, plugins are installed from a dialog that opens when the user types `/plugins` in the prompt box.